Typing the keyword `ultrathink` in Claude Code runs that turn at `xhigh` effort. The terminal worked this way already, and version 2.1.316 (October 31, 2026) brought VS Code in line with it. For people who do not want the keyword active, that release also introduced an off switch, the variable `CLAUDE_CODE_DISABLE_ULTRATHINK`.